Narrowing the scope of a request is the remedy when a review agent covers too much code or the wrong files. A user can list the files that deserve attention, cite the pull request number or the branch, or include a phrase like "recent changes" or "git diff". These fixes come from the troubleshooting advice in the README of Anthropic's PR Review Toolkit plugin, `pr-review-toolkit`.